A moving company's quote bot pairs web browsing with a custom distance calculator, all on `claude-opus-4-8`. Middleware stamps the current tab list onto every outgoing result, including calculator answers and failed clicks, and sometimes stamps it twice.

The tab list in question is the `browser_state` content block of the browser use tool (`browser_toolset_20260801`), and its placement has three rules. It may appear only in a `tool_result` that answers a call to one of the browser toolset's member tools, such as `navigate` or `left_click`. It may appear once per `tool_result` at most. It never goes on a result marked `is_error: true`.

So the middleware has to skip calculator results, skip errors, and check whether a block is already present. When a browser call has no tab state worth reporting, omitting the block is how the bot says so.